Callbacks or promises, CDN or npm: these differences separate the two ways of using the Zoom Meeting SDK on the web. Code built on `ZoomMtg.*` with callbacks belongs to Client View, which is tied to the CDN. Code that calls `ZoomMtgEmbedded.createClient()` and handles promises belongs to Component View, which is tied to npm. The Zoom plugin for Claude records this pairing in its reference "Meeting SDK Triage Intake (What to Ask First)".